A freelancer sells a cataloguing helper to public libraries. He built it on the Claude API, where the helper's model, prompt and tools are stored once and reused by ID. A new client buys everything through Google Cloud, so he starts writing his own JSON file format and version counter to imitate that storage.

He can stop. What he relies on is the agent configuration in Claude Managed Agents, and it is supported beyond the Claude API on three more platforms: Amazon Bedrock, Claude Platform on AWS, and Claude Models on Google Cloud (Anthropic managed). The last of these is the one to look at for this client.

Two conditions carry over to his proposal. The feature is in beta on every model and requires the beta header `managed-agents-2026-04-01`. On Amazon Bedrock, some agent configuration behavior works differently, which he should check before porting the helper for a library that uses Bedrock.